For a project that gets opened often, Claude offers a shortcut in the left side panel of the account. There are two ways to put a project there. With the project open, the pin icon at the upper right does it. From the Projects page, the project's "..." button brings up a menu containing "Pin." Either route pins the project for quick access.